**I'm building a harness that reads Claude Code's stderr and needs to detect unknown model IDs. What format can I rely on?**

Match on the prefix `[claude-code:unrecognized_model]`. One space follows it, then a one-line JSON object:

```text
[claude-code:unrecognized_model] {"model":"my-proxy-model","query_source":"sdk"}
```

Two fields are always present. `model` is the model string as you configured it. `query_source` is the request path that used the model: for example, `sdk` for the main conversation of a `-p` (non-interactive) run, or a value starting with `agent:` for a subagent.

Parse the object leniently. A later Claude Code version can add fields, so your code should ignore any field it doesn't expect.